"We set a generous limit for your app and we're nowhere near it," writes an engineer at a robotics company whose requests in a datasheet-summarizing tool are being refused. The company pays for the tool's Claude usage through its own Claude organization.

Under Linked billing, a beta feature of Claude Platform OAuth, two customer-side limits can stop these requests:

- **The spend cap for the app.** This is an optional monthly cap that the customer sets for the developer's app.
- **The organization's monthly spend limit.** This applies to the customer's whole Claude organization.

Hitting either one makes the Claude API refuse requests billed to that customer, so room under the app's cap doesn't rule out the organization's limit. Support should ask the engineer to check both. Refusals also happen when no credit on the customer's account can pay or when the connection has ended.